Claude Opus 4.7 has the largest listed tool use system prompt on the Claude API. The prompt, which the API adds automatically when a request uses `tools`, is 675 tokens with `tool_choice` of `auto` or `none` and 804 tokens with `any` or `tool`. These counts assume at least one tool and are added to the request's normal input and output tokens.